With "Include sensitive topics in memory" turned on, Claude saves subjects like health or religious beliefs from that point forward; earlier mentions aren't added retroactively. Every such save triggers a notice above the message box so you can review the item or update your settings. On Claude for iOS or Android, the notice requires the latest app version: an older version shows no notice and Claude doesn't save the sensitive topic. Declining the notice, or switching the setting off later, makes Claude remove sensitive items it has already saved.